**Wheel-scrolling Claude Code from a different tmux pane**

Picture a tmux window where Claude Code runs in fullscreen rendering (a research preview) in one pane while you work in a second, active pane. Fullscreen rendering does run under tmux, but scrolling the Claude Code pane with the wheel in that situation depends on tmux's mouse mode. Enable it by putting the following in `~/.tmux.conf`, and reload the config afterward:

```bash
set -g mouse on
```